**Preparing the new release of self-hosted Claude Managed Agents**

Preparing the new release is the stage of a self-hosted Claude Managed Agents upgrade that happens ahead of the maintenance window, the period when the server is unavailable. It consists of extracting the new release's archive and giving the extracted release a copy of your settings. Nothing old gets deleted at this stage: the old archive, the old images, and the old settings are kept for a rollback.